**Q: I changed the scopes on our Zoom app after colleagues had started using it. Am I right that they need to consent again?**

Yes. The Zoom plugin for Claude, in Anthropic's `knowledge-work-plugins` repository, covers this in its guide "Enterprise App Deployment (Account-Wide Install / Approval)". Scopes are the permissions an app requests, and one of the guide's common fixes is to make sure the required scopes are approved and that users have re-consented if the scopes changed. Approval and re-consent are both part of that check.

The guide lists another common fix for company-wide Zoom deployment problems that is worth checking at the same time: confirm that the app is configured for the right audience and the right install flow.